Tomás holds coins that he does not plan to sell this year, and they are sitting idle. He wants to compare what he might earn by putting them to work, and on what conditions, before committing to anything.

The OKX-Global-ATK-Simple plugin, available in the Claude marketplace, has a connector that lets users explore yields and terms for two groups of products on the OKX crypto exchange. The first group is structured products, where the listing names Dual Investment. The second group is earn offerings, namely flexible savings, on-chain staking and lending.

Because the connector's access to OKX is read-only, it serves the comparison stage of Tomás's decision: he can look at the yields and terms side by side. He sets it up by choosing "Add to Claude" on the OKX-Global-ATK-Simple marketplace page.